Each morning Oskar ran `/model opus` in Claude Code, and each new launch dropped him back on Sonnet. The cause was a line he had added to his shell profile long ago, setting `ANTHROPIC_MODEL=sonnet`.

With `ANTHROPIC_MODEL` set, Claude Code returns to that variable's model at the next launch, no matter what was saved with `/model`. Oskar's saved choice was being outranked every time.

What he wanted was a starting model that gives way once he saves a preference, and `ANTHROPIC_DEFAULT_MODEL` behaves that way. It needs Claude Code v2.1.236 or later. A choice saved with `/model` takes precedence over `ANTHROPIC_DEFAULT_MODEL`, on later launches too. Oskar can remove the old line and, if he still wants a fallback, use this one:

```text
ANTHROPIC_DEFAULT_MODEL=sonnet
```

Anyone who wants each launch to disregard the saved `/model` choice should keep `ANTHROPIC_MODEL` instead.